**Q: As far as I know, a `PostToolUse` hook can only rewrite output from MCP tools, using `updatedMCPToolOutput`. Is there nothing for other tools?**

There is a field for all tools. Version 0.2.121 of the Claude Agent SDK for TypeScript added `updatedToolOutput` to `PostToolUseHookSpecificOutput`, the type for what a `PostToolUse` hook returns as its hook-specific output. Setting `updatedToolOutput` replaces the tool's output, and it works on all tools, MCP (Model Context Protocol) tools included.

The same release deprecated `updatedMCPToolOutput`. On 0.2.121 or later, write new hooks with `updatedToolOutput`, and move existing hooks that set `updatedMCPToolOutput` over to the newer field.